One `toolPolicy` entry, `sharepoint_get_lists` set to `blocked`, disables two capabilities at once in a third-party (3P) Claude Desktop deployment: SharePoint lists and HTML pages. When they are left on and `scope` permits them, Claude's default is to ask before changing or publishing anything. Both were introduced on 2026-12-10 in v19.9903.0 as part of the built-in Microsoft 365 connector.